Primary and backup models are named in two separate places when Python code asks the Claude SDK to recover from refusals. The primary, such as `claude-opus-5-5`, is the `model` value passed to `client.beta.messages.create(...)`. The backups are listed once, at client construction, as dicts like `{"model": "claude-opus-4-8"}`. That list is the argument to `BetaRefusalFallbackMiddleware`, the class behind the beta client-side fallback feature.

```python
from anthropic import Anthropic, BetaRefusalFallbackMiddleware

backups = [{"model": "claude-opus-4-8"}]
client = Anthropic(middleware=[BetaRefusalFallbackMiddleware(backups)])

reply = client.beta.messages.create(
    model="claude-opus-5-5",
    max_tokens=1024,
    messages=[{"role": "user", "content": "Explain how stack canaries work."}],
)
print("Served by", reply.model)
```